# Design note: what to preserve around an EFS customer-owned S3 bucket

A team adopting customer-owned storage for Enterprise Frontier Safeguards (EFS, beta) with Amazon S3 takes on assets that outlive day-to-day use. The bucket holds Sealed Safety Data that Anthropic writes, and the Claude Console lists it under **Storage destinations**.

**Setup artifacts.** If you build the IAM roles with your own tooling, archive the file from the **Connect storage** dialog and record the role names. Should Anthropic's access be removed, the repair is to recreate roles with identical names, using the trust policies and permissions in that file. Without the file, you need your Anthropic account team.

**The old bucket after a move or a stop.** Neither event releases the bucket. Keep it, along with Anthropic's access, until all of its contents have passed the retention period and its entry has left **Storage destinations**. Don't design teardown around the bucket emptying itself, since some objects stay afterward.

**Platform differences.** A bucket that a workspace used before and none uses now shows **Draining**. Where the storage destination can't be deleted, talk to your account team before withdrawing Anthropic's access. Claude Platform on AWS makes this the standing case: once a workspace has used a destination, deletion isn't available and the status remains **Draining**. Plan there to keep both the bucket and the access.

**An escalation contact.** Put the account team in the runbook. After a write failure, Claude Platform allows about 72 hours from sending before unrecovered Sealed Safety Data is deleted. Claude Platform on AWS can allow less, so the runbook for that platform should report a failure the moment it is noticed.